**I've integrated payment APIs before, and auth is where I lose the most time. Am I right that the Mastercard Developers plugin for Claude has guides for both OAuth versions?**

You are right, and there is a third guide as well. The Mastercard Developers plugin, listed in the Claude marketplace, provides authentication guides for OAuth 1.0a, OAuth 2.0 and Open Finance. Each guide has its own tool. An agent calls `get-oauth10a-integration-guide` for OAuth 1.0a, `get-oauth20-integration-guide` for OAuth 2.0, and `get-openfinance-integration-guide` for Open Finance. These three are among the nine tools that the plugin offers for connecting an AI assistant to Mastercard's developer platform.